To connect an app, add a skill, or manage a plugin in the unified Claude experience, which combines chat and Claude Cowork in one conversation, look in the sidebar. All three kinds of extension are handled from one place, but its label varies. Some people see **Plugins** or **Explore**, and they should use whichever of those appears. Otherwise the entry is called **Customize**, and its address is claude.ai/customize.